**Two transcripts, two edits: placing a `failed` result in `messages`**

Suppose an agent on `claude-opus-5-6` uses async tools on the Claude Messages API. Its `run_tests` call (`toolu_01`) was answered with `status: "running"`, and the process now has to shut down. The call needs a `failed` result whose `content` holds the job ID, then unsent output, then the sentence `This tool call was stopped before it finished. Its outcome is unknown.` Where the result goes depends on how `messages` ends.

*Transcript A ends with Claude's call to `wait`*, the tool Claude uses when it has nothing to do until a result arrives. The application was holding that call (`toolu_02`) unanswered. Because a response follows the running result, the `failed` result is added, and the open `tool_use` block is answered in the same message with the recommended text:

```json
[
  {"type": "tool_result", "tool_use_id": "toolu_02", "content": "A result arrived."},
  {"type": "tool_result", "tool_use_id": "toolu_01", "status": "failed",
   "content": "Job 12: This tool call was stopped before it finished. Its outcome is unknown."}
]
```

*Transcript B ends with a progress update*, a later running result reporting `120 of 228 tests done so far. FAILED test_login`, and no response from Claude follows it. Here the `failed` result replaces the update rather than becoming a second result. The update's output has to be carried over, or it's lost:

```json
{"type": "tool_result", "tool_use_id": "toolu_01", "status": "failed",
 "content": "Job 12: 120 of 228 tests done. FAILED test_login. This tool call was stopped before it finished. Its outcome is unknown."}
```

Neither edit calls for a request at shutdown, since the stored result applies the next time the conversation is sent. Had the conversation been continuing with only this call ended, the result would travel in the next request.